Hamid administers a domain that lists 30 remote MCP servers, and he has been testing how each server's description file is served, one request at a time.

Those files are Server Cards, and the list at `/.well-known/ai-catalog.json` is an AI Catalog. The MCP Inspector web client (since 2.21.0) produces a per-check report called **Server Card Hosting Checks**. Hamid can open it in two ways. With a Streamable HTTP or SSE connection, **Run hosting checks** is in the **Server Card** section of **Connection Info**. Without connecting, he picks **Add Servers → Import from Server Card…**, switches the **Fetch** split button to **Check**, and enters his domain.

For a domain, the report covers the catalog and the first 20 cards listed. His remaining ten are reported as skipped, though **Check** also accepts an individual card's URL.